**Why a plugin's monitors do not start in Claude Code**

On Claude Code v2.1.310 or later, an installed plugin whose monitors never start may be held back by organization policy. Monitors launch only for force-enabled plugins once the organization's managed settings contain `"allowManagedHooksOnly": true`. A force-enabled plugin is one that managed settings turn on through `enabledPlugins`, so an administrator who wants a particular plugin's monitors to run under this policy force-enables that plugin there.